`create_file_with_content` and `get_file_content` are the official documented Zoom Docs tools, as stated by the zoom-mcp skill in the partner-built Zoom plugin for Claude. The skill names them right after pointing to `zoom-docs-mcp`, the dedicated MCP server for Zoom Docs creation and retrieval. Its "Create a Zoom Doc" example, kept in Anthropic's knowledge-work-plugins GitHub repository, uses `create_file_with_content` to make the new document.

```text
create_file_with_content
get_file_content
```